**API keys generated in the AWS Console**

An API key generated in the AWS Console is one of the two credentials that a self-hosted worker can use for Claude Managed Agents (beta) on Claude Platform on AWS. AWS IAM (SigV4) is the other. The worker is the process you run to claim queued sessions and execute the agent's tool calls locally. This key is different from the environment key generated in the Claude Console, which doesn't work on Claude Platform on AWS.